A stamp-collecting app shows a badge when an album page photo will reach Claude at full resolution. The developer needs an exact yes-or-no test and borrows it from a Python `resized_size(width, height, max_edge, max_tokens)` helper, which computes the size the Claude API resizes an image to. Its fit check, written here as a standalone function, is:

```python
import math

def fits(w, h, max_edge, max_tokens):
    return (math.ceil(w / 28) * 28 <= max_edge and math.ceil(h / 28) * 28 <= max_edge
            and math.ceil(w / 28) * math.ceil(h / 28) <= max_tokens)
```

Each side is rounded up to a multiple of 28 before it meets the edge limit, and the last condition tests the visual-token cost. The limits are 2576 and 4784 for Claude 4.7 and later models, and 1568 and 1568 for all others.

When the check passes, `resized_size` returns the original width and height, and the badge shows. The helper's result is always the size before padding.